Thousands of seed varieties need catalog blurbs before spring, and each blurb depends on germination figures held by a remote tool server. The garden supplier's developer plans to prefetch all the figures into the prompts, guessing that bulk requests to Claude can't call tools on that server or would charge extra for it.

The prefetch step isn't needed. The Message Batches API accepts `mcp_servers` in its requests. This parameter belongs to the MCP connector, the beta feature that connects Claude to remote Model Context Protocol (MCP) servers without a separate client, and it is paired with a matching `mcp_toolset` in `tools`. MCP tool calls through the Batches API are priced the same as those in regular Messages API requests.

One organization setting can block the job. If an admin has turned off **Allow access to the MCP connector** in the Claude Console, each batch request that includes `mcp_servers` gets an `errored` result.